**Q: How should an eval work out cost per trial? And where does the LLM judge's bill go?**

Anthropic's eval-audit-and-sweep skill covers both points in its audit checklist. Cost per trial should come from the token counts recorded for that trial and the relevant per-token prices, including any separate rates for cached input, reasoning or thinking tokens, or tool use. A flat assumed rate does not meet the check. When the grader is itself an LLM, its cost belongs in a separate record from the cost of the system under test. The stated reason is that mixing the two would dampen the relative differences between sweep arms, the model and parameter configurations being compared.